Entra admin consent can be skipped by some organizations configuring the Claude Office add-in with the `claude-for-msft-365-install` plugin. This applies when the add-in authenticates through Google OAuth rather than Entra and the organization has not opted into per-user config. Choosing per-user config brings the consent step back, and the wizard returns to Step 2 after that decision is made in Step 3. The path that relies on Google OAuth in this way is Vertex AI.